An open tool-use block blocks the retry in a stream under server-side fallback, the Claude API beta that sends refused requests to another model. The rule covers client tools, server tools and MCP tools alike. The refusal is returned, the open block's input can be cut off, and the refusal can still have a token for your own retry. A non-streaming request without a schema is retried at the same point. Fallback models themselves can call tools, as the requested model can.